Lena runs a customer chat backend for an online bicycle shop, written in Java. A teammate mentioned a Claude API option concerned with speed, but when she searched the SDK version in her build, 2.13.0, she could find no support for it.

The option is called speed mode, and the Anthropic Java SDK added support for it in version 2.14.0, released on 2026-02-07. That was two days after 2.13.0 (2026-02-05), the release that introduced Claude Opus 4.6 and adaptive thinking, which is why a project that had just upgraded for the new model could still lack it. Speed mode support was the only feature listed for 2.14.0. Lena needs to move her dependency from 2.13.0 to 2.14.0 to get it.